`claude-fable-5-1` is the model ID that gets replaced when code moves from Claude Fable 5.1 to Claude Fable 5.2. Its successor is `claude-fable-5-2`. In Python the edit looks like this:

```python
model = "claude-fable-5-1"  # Before
model = "claude-fable-5-2"  # After
```

The new string works on the Claude API, Claude Platform on AWS, Google Cloud and Microsoft Foundry. Amazon Bedrock uses an inference profile ID instead, such as `global.anthropic.claude-fable-5-2`, on the `bedrock-runtime` endpoint only. Swapping the ID starts the migration, and Claude Fable 5.2's four breaking changes still need a review.